Justin Dorfman, Open Source Community Manager at the code intelligence company Sourcegraph, described the problem that preceded its use of Claude for feedback analysis. In Anthropic's case study he said, "there was a disconnect between the community and our product team." Reducing churn and increasing retention, in his account, required listening to customers. He also called those customers crucial for gauging developers' use of AI, which informs the enterprise offerings that Sourcegraph builds.